When neither the message stream nor the captured Write tool calls yield a plan from a Claude Agent SDK agent in plan mode (`permission_mode="plan"`), one more location is worth checking. The Claude Cookbook's Python chief of staff notebook picks the newest plan file there and accepts it only when it was created within the last 5 minutes; an older file is ignored. That safety-net location is Claude's internal plan directory, `~/.claude/plans/`.